**Q: We're about to roll out Claude Desktop on 3P (third-party) to laptops behind our corporate proxy. How much network configuration should I budget for?**

Probably none. In most environments, Claude Desktop on 3P works behind a corporate HTTP proxy with no extra configuration. Three situations call for setup:

- **You want a proxy other than the one in the OS settings.** Pin one from managed configuration with the `egressProxyUrl` or `egressProxyPacUrl` key, which needs Claude Desktop 1.44121.1 or later.
- **Your proxy inspects TLS traffic.** Have the devices trust the proxy's certificate.
- **Your proxy asks for a username and password.** Run a local forwarding proxy on each device, such as Cntlm or Px, that authenticates to the corporate proxy.

Check your network against those three cases before the rollout.